**Q: I'm new to this feed. Is there a quick way to tell whether an agent proxy rule just lets traffic through or actually modifies it?**

Look at `mutation_kinds`. In the Claude Compliance API's activity list (`GET /v1/compliance/activities`), both `ccr_agent_proxy_rule_created` and `ccr_agent_proxy_rule_updated` can carry this optional array. An agent proxy rule decides what happens to a session's matching outbound requests, and `mutation_kinds` names the kinds of change it makes to the requests it allows. There are five possible values:

- `"inject_credential"`
- `"route_to"`
- `"set_header"`
- `"strip_header"`
- `"unspecified"`

Each kind is listed once, so the array tells you which kinds of change apply and not how many changes of each kind there are. On the updated activity, it describes the rule as it stands after the update.